**Scheduling sign-off on the Platform Zero Data Retention terms. How many admins do I book?**

*Our company has two Claude API organizations and one on Microsoft Foundry, all linked in the Verification Portal.*

One person, accepting once, in an organization that's on the Claude API. That person must be an admin of each linked organization, except those on Claude Platform on AWS, Claude Models on Google Cloud (Anthropic managed), or Microsoft Foundry. In your setup, they need admin on both Claude API organizations but not on the Foundry one.

The acceptance covers linked organizations that are set to **Customer use** and aren't HIPAA-ready. Plan how you'll separate eligible traffic beforehand, because accepting too early can give ZDR to end customers who aren't eligible.